**Finding cache diagnostics in the Java Messages classes**

Java developers looking for cache diagnostics find them under `diagnostics`, which exists on `MessageCreateParams` and on `Message`. The feature reached general availability on 2026-09-28. Three other additions share that date: typed event type values for filtering the Managed Agents events list, `include_inherited` and `source` on workspace rate limits, and a thinking type called `between_tools`. The release that carried them was Anthropic Java SDK 2.66.0.